An insurance-quote app has a lead agent that delegates pricing checks to a saved helper agent. The helper now has a version 2. The developer updated only the lead's system prompt, hoping to refresh everything, but delegation still went to the earlier helper.

In Claude Managed Agents (beta), an update that doesn't send the `subagents.predefined_agents` list, which names the saved agents the lead can delegate to, keeps the versions already pinned. The fix is to update the lead agent so the list references the wanted version. The `multiagent_20261001` type shown here is not available on Amazon Bedrock.

```json
{
  "multiagent": {
    "type": "multiagent_20261001",
    "subagents": {
      "type": "enabled",
      "predefined_agents": [
        { "type": "agent", "id": "agent_01Lm4cV8yQ2tNs7XbKdR5h", "version": 2 }
      ]
    }
  }
}
```

An entry sent without `version` is pinned to the helper's latest version when the update sends the list.